**When Claude picks the wrong tool**

An agent built on the Claude API may fail to call the tool that a task requires. One tempting response is to add a list of the available tools to the system prompt, but that repeats schemas the request already contains and spends tokens on every call. The problem is better corrected where it starts, in the tool definitions. Give each tool a more precise name, and rewrite the descriptions so that they do not overlap. Those two edits usually resolve tool-selection mistakes with no added token cost.